**Filter comparators in the Linear GraphQL API**

*Q: Filter syntax for Linear? I want unassigned issues that aren't finished.*

Each field is wrapped in a comparator, in the form `{ field: { op: value } }`. The linear-api skill's reference in anthropics/claude-tag-plugins lists which operators suit which types. `eq`/`neq`, `in`/`nin` and `null` work on all field types. Numbers and dates take `lt`/`lte`/`gt`/`gte`. Strings take `contains`/`notContains`, `containsIgnoreCase` and `startsWith`/`endsWith`. For your two conditions, the first filter below matches unassigned issues and the second excludes completed and canceled ones:

```graphql
{ assignee: { null: true } }
{ state: { type: { nin: ["completed","canceled"] } } }
```